The 24-hour limit in Enterprise Frontier Safeguards (EFS) on Amazon Bedrock concerns the storage that holds retained Claude prompts and responses. When the S3 bucket or its KMS key becomes unavailable, access has to be restored within 24 hours. Past that point, end customers can lose access to the models that EFS covers. The exposure extends to all end customers who use the affected bucket and key, so one outage can reach several of a platform's customers if they share that storage.